A reply time logged in the morning and another logged that evening can differ even when nothing in a Claude API application has changed, since traffic load and time of day both move latency. Subtracting one from the other therefore says little about an edit made in between. The valid test reruns the existing configuration next to the new one, using the same tasks and the same client, within one run. In the claude-api skill, `/claude-api latency-optimize` states this as the ground rule "Compare within one run."